The call-logging component belongs to the Zapier for Sales plugin on the Claude marketplace. Working through Zapier, it pulls call notes and transcripts from five tools: Plaud, Fathom, Fireflies.ai, Aircall and Dialpad. It then logs summaries in the CRM (customer relationship management system) as notes or tasks. The listing says to use it when a user makes a request such as "log my calls to Salesforce".